# Questions on Social, Support and Internal Tone in Brand Voice

These answers describe the tone model in Brand Voice, Tribe AI's plugin for Claude Cowork. Its Tone-by-Context Matrix is a table that sets formality, energy and technical depth for each kind of content.

**What does the matrix set for social media?**
Social media gets Low-Medium formality, High energy and Low technical depth, under the principle "Brevity and personality".

**What about customer success?**
The settings are Medium formality, Warm energy and Medium technical depth, and the principle is "Empathy and competence".

**What is Warm energy, and how does it differ from the other levels?**
Warm is empathetic and supportive, and it is meant for customer success, objection handling and bad news. It is one of four energy levels. High relies on active verbs and short sentences for product launches, cold outreach hooks and social media. Medium holds a steady pace in discovery content, follow-ups and case studies. Low is measured and deliberate, and it serves legal language, policy docs and sensitive topics.

**How should internal comms sound?**
The principle is "Authentic, less polished". Formality is Low, energy is Medium, and technical depth varies.

**What separates the formality levels?**
Low formality allows casual language and contractions and lets personality show through, which fits social media, internal comms and Slack. Medium is clear and professional but conversational, as in most emails, presentations and blog posts. High uses complete sentences, industry terminology and a structured format for proposals, RFPs and enterprise comms.